Where should the instructions go? Priya, a computer science student, has written a short file that teaches her agent to roll dice. It sits in a `notes` folder, and she is unsure where VS Code would ever find it.

Her file belongs in an Agent Skill, which is a folder containing a `SKILL.md` file. VS Code, used with GitHub Copilot, looks for Agent Skills in `.agents/skills/` by default. Each skill has its own folder in that directory, and the folder name must match the skill's `name` field. For a skill named `roll-dice`, Priya creates this path relative to the project root:

```
.agents/skills/roll-dice/SKILL.md
```

To confirm the location, she opens the Copilot Chat panel, selects **Agent** mode and types `/skills`. The `roll-dice` skill should appear in the list.